Quotes in a librarian's reading-guide tool look ragged. The passages that Claude points to in a paper show up broken across several lines, with stray gaps in the middle of sentences, and the one-line reference list she designed falls apart.

Each citation returned by the Claude API citations feature has a `cited_text` field holding the passage from the document, and that passage can contain line breaks such as `\r\n`. The Claude Cookbook's Citations notebook, which uses the Python `anthropic` SDK with `claude-sonnet-5-5`, normalizes the whitespace before display. It replaces `\n` and `\r` with spaces, then collapses any repeated spaces that result:

```python
cited_text = citation.cited_text.replace("\n", " ").replace("\r", " ")
cited_text = " ".join(cited_text.split())
```

In this code, `citation` is one item from a text block's `citations` list. After both steps the quote is a single line with one space between words.